A DevOps engineer's provisioning script times out while creating a package of access for Claude in Slack, and its retry loop is about to fire the same request again. That could leave a duplicate. The package is a Claude Tag Bundle, created through Anthropic's beta Organization API with Create Bundle:

```
POST /v1/organizations/claude_tag/bundles
```

A matching name does not block the second call. Two Bundles may share the same `display_name`, so a repeated request produces a second Bundle. Anthropic's API reference advises a different sequence after a timeout or a 5xx error: wait briefly, then list the Bundles before sending the request again.

```
GET /v1/organizations/claude_tag/bundles
```

That list is ordered newest first by `created_at`, so she can check the top of it for the Bundle before retrying.